**Q: I've run Postgres for years. Am I right that the Prisma plugin for Claude Code handles backups too, and not only queries and migrations?**

Yes, backups are included. The Prisma plugin's listing in the Claude plugin marketplace gives five key capabilities, and handling backups and connection strings is one of them. The other four are creating and configuring databases, executing queries and analyzing the results, managing schema migrations, and opening Prisma Studio to browse data. Prisma Studio is the tool that the plugin opens when a user wants to look through the contents of a database. Taken together, the list runs from initial database setup through querying and structural changes to backups and data browsing.